**MCP architecture: where tools live**

The architecture of the Model Context Protocol (MCP), which connects Claude to external services, changes who carries the work of tools. Two jobs move: defining a tool and executing it. Instead of remaining on the developer's own server, both are taken over by specialized MCP servers, meaning the servers that expose tools, resources and prompts for MCP clients to consume.